**Q: I've used plenty of chat-style coding tools. Am I right that Bridgewater's Investment Analyst Assistant let analysts change the code directly instead of prompting for every small fix?**

Yes, according to Aaron Linsky, CTO - AI/ML at Bridgewater Associates. Speaking in September 2023 about the upcoming Investment Analyst Assistant, which the firm was building with Claude on Amazon Bedrock, he said the tool enables the editing of code in place. Analysts could choose when to use Claude and when to make a simple change themselves. Linsky said: "This enables quicker loops and lets the Investment Analyst Assistant iterate on the updated codebase; something that many other chat-style assistants simply don't offer."